# Worked Example: Toggling Two Hookify Rules

The configure command of the hookify plugin (anthropics/claude-plugins-official) enables or disables hookify rules, which are markdown files with YAML frontmatter. This example follows its instructions for a project with three rules.

**The prompt.** Claude is told to ask through the AskUserQuestion tool:

```json
{
  "questions": [
    {
      "question": "Which rules would you like to enable or disable?",
      "header": "Configure",
      "multiSelect": true,
      "options": [
        {
          "label": "warn-dangerous-rm (currently enabled)",
          "description": "Warns about rm -rf commands"
        },
        {
          "label": "warn-console-log (currently disabled)",
          "description": "Warns about console.log in code"
        },
        {
          "label": "require-tests (currently enabled)",
          "description": "Requires tests before stopping"
        }
      ]
    }
  ]
}
```

Because `multiSelect` is `true`, the user can pick more than one option. Each label has the form `{rule-name} (currently {enabled|disabled})`, and each description briefly summarizes the rule's message or pattern.

**The selection.** Suppose the user picks `warn-dangerous-rm` and `warn-console-log`. The label tells Claude each rule's present state, and the command says to flip it. The first rule goes from enabled to disabled, and the second goes from disabled to enabled.

**The edits.** For each chosen rule, Claude is to read the file and then change it with the Edit tool, allowing for values written with or without quotes. For `warn-dangerous-rm`:

```
old_string: "enabled: true"
new_string: "enabled: false"
```

For `warn-console-log`:

```
old_string: "enabled: false"
new_string: "enabled: true"
```

**The confirmation.** The command ends by having Claude show what changed, with rules sorted into three groups:

```
## Hookify Rules Updated

**Enabled:**
- warn-console-log

**Disabled:**
- warn-dangerous-rm

**Unchanged:**
- require-tests

Changes apply immediately - no restart needed
```

The rule the user did not select, `require-tests`, appears under Unchanged.